**Fetch export** is the button in Claude Desktop's import dialog that downloads your chats and projects from Claude for Government Web, the web app, after you have signed in to it. Check first that the email address shown is your work address. When the download finishes, click **Continue**, review what will be added, and click **Import**. The import can take a few minutes.